Members of a help channel may want to see which instructions Claude is following there, or fix one that is wrong. Both actions are open to every person in the channel and are not limited to the owner. Claude Tag, which lets Claude work in channels as @Claude, stores those per-channel instructions in a place called channel memory, and that is what members read and correct.